The `anthropics/claude-tag-wif-gateway-sample` gateway accepts only ES256 signatures on Claude Tag identity tokens. For each accepted issuer, it fetches signing keys from the `jwks_uri` named in that issuer's discovery document:

```
<issuer>/.well-known/openid-configuration
```

By default the only accepted issuer is `https://identity.anthropic.com/agents`. The token's `iss` claim determines which key set is used, so a key published by one issuer never verifies a token that names another.